Wanjiru's weekly audit has stopped producing results. Her computer was awake and the app was open, and even starting the task by hand with **Run now** does nothing.

One cause to check in Claude Code Desktop is the model assigned to the scheduled task. If a task's model requires usage credits on her plan, Desktop can skip its runs, and that includes runs she requests with **Run now**.

The fix is on the task's detail page. In the **Code** tab, Wanjiru clicks **Scheduled** in the sidebar (labeled **Routines** if her app uses the earlier name) and then clicks the task in the list. From there she has two ways to get it running again: switch the task to a different model, or choose to continue with usage credits. Local scheduled tasks require Claude Desktop 1.1.5368 or later.